**Practice set with answers: tool parameters in the Anthropic Go SDK**

**Exercise 1.** A price monitor uses the web fetch tool, and its fetches must bypass the cache. Write the param.

*Answer.* Set `UseCache` to false.

```go
fetch := anthropic.WebFetchTool20260318Param{
    UseCache: anthropic.Bool(false),
}
```

**Exercise 2.** Fill in the missing field for BM25 tool search, then name the matching value for the regex variant.

*Answer.* Both tool-search params require an explicit `Type`.

```go
search := anthropic.ToolSearchToolBm25_20251119Param{
    Type: anthropic.ToolSearchToolBm25_20251119TypeToolSearchToolBm25_20251119,
}
```

`ToolSearchToolRegex20251119Param` takes `anthropic.ToolSearchToolRegex20251119TypeToolSearchToolRegex20251119`.

**Exercise 3.** One request uses `CodeExecutionTool20260521Param`, and a different request uses `BetaAdvisorTool20260301Param`. Which client method serves each?

*Answer.* That code execution tool is non-beta, so its request goes to `client.Messages.New`. The advisor tool lives in the beta namespace, so its request goes to `client.Beta.Messages.New`.

**Exercise 4.** A response contains a `CodeExecutionToolResultBlock`, the block type that can replace `BashCodeExecutionToolResultBlock` when another tool lists code execution in its `AllowedCallers`. Which output field might be unavailable?

*Answer.* `Content.Stdout` is the one, because an encrypted result does not carry it. `Content.Stderr` and `Content.ReturnCode` are the same fields found on the Bash block.

**Exercise 5.** A `ToolParam` named `t` describes a custom tool. How does it enter the `Tools:` slice?

*Answer.* It is wrapped as `anthropic.ToolUnionParam{OfTool: &t}`. Each element of that slice is a `ToolUnionParam`, and an Anthropic-defined tool uses its own matching `Of*` field in place of `OfTool`.